Showing a question in a modal, listing options to choose from and pausing the agent loop until the user replies are all things Claude Code can do because asking a question is promoted to a tool there. The same reasoning applies to other agents on the Claude API. An action that would benefit from its own interface is a candidate for a dedicated tool instead of a bash command.